**`grant_required` on Create Workspace. Is there now a half-made workspace I need to find, and what's my next move?**

There's nothing to find, because the workspace wasn't created. Under Enterprise Frontier Safeguards (EFS, in beta), if Anthropic approved only specific workspaces, that approval doesn't cover a new one. An Admin API Create Workspace request with your customer-owned bucket attached can then return `grant_required`.

The next move depends on your organization. If it has Legacy Zero Data Retention (ZDR), contact your Anthropic account team. If it doesn't, take three steps in order: create the workspace without a bucket, ask your account team to have it approved, and then attach your bucket.